The `speed` dimension is where fast mode shows up in `/v1/organizations/usage_report/messages`, and it helps monitor standard versus fast mode usage. This request returns a week of daily fast mode usage for each model:

```bash
curl "https://api.anthropic.com/v1/organizations/usage_report/messages?starting_at=2026-02-01T00:00:00Z&ending_at=2026-02-08T00:00:00Z&speeds[]=fast&group_by[]=model&bucket_width=1d" \
  -H "anthropic-version: 2026-10-21" \
  -H "x-api-key: $ANTHROPIC_ADMIN_KEY"
```

The endpoint is part of Claude Platform's legacy Usage and Cost API, supported for Claude Console organizations.